**Q: Does the Common Room plugin's weekly briefing in Claude cover my whole month of meetings, internal ones included?**

No on both counts. The Weekly Prep Brief feature of the Common Room plugin for Claude generates a briefing for every external call in the next seven days, according to its marketplace listing. The described scope is a one-week window and external calls. The briefing contains company context, attendee profiles, signal highlights, and recommended objectives. Signal highlights draw on the kind of data the listing attributes to the plugin: product usage, engagement, and intent signals.